Who looks at it when something gets flagged? The lead developer of a furniture maker's internal CAD-scripting helper assumed that people at Anthropic would, and so left that job off the launch plan.

Under Enterprise Frontier Safeguards (EFS), in beta on Claude Platform, that assumption is wrong. Anthropic Human Review is always off with EFS. It isn't a separate switch to remember: when you save the EFS settings for a workspace on the Data retention page, the Claude Console turns Anthropic Human Review off for that workspace.

The reviewing then belongs to your organization, which is responsible for any Safety Cases that Anthropic sends. Decide who on the team reviews them and make sure the cases can reach that person. They arrive in your bucket if you select it under **Safety Case and Transcript storage**. Otherwise the team gets them only with access to the Safety Cases API.